# Code review: a draft alerts tool for a Python MCP server

The draft below follows the Model Context Protocol (MCP) weather server tutorial and uses the Python MCP SDK (2.4.0 or higher). It fetches active alerts from the National Weather Service (NWS) API. These are the lines under review:

```python
class Alert(BaseModel):
    event: str
    area: str

async def get_alerts(state: str) -> CallToolResult:
    url = f"{NWS_API_BASE}/alerts/active/area/{state}"
    ...
    event = props.get("event", "Unknown")
    ...
    text = "\n".join(format_alert(alert) for alert in alerts.alerts)
```

**Fields without descriptions.** The SDK turns Pydantic `BaseModel` classes into output schemas, and clients use an output schema to know the shape of the data they will get. A `description` explains a field to anyone reading that schema. Write `event: str = Field(description="The kind of weather event")`, and do the same for `area`.

**Return type.** This tool assembles its own `CallToolResult`, the result object that holds text and structured content. Name the Pydantic model that describes the structured part as the second item: `Annotated[CallToolResult, Alerts]`. `Alerts` is the class that wraps `alerts: list[Alert]`.

**State code.** The tutorial's version uppercases the two-letter US state code before building the URL:

```python
state_code = state.upper()
url = f"{NWS_API_BASE}/alerts/active/area/{state_code}"
```

**Fallback values.** `props` is one alert's properties dictionary. `props.get("event", "Unknown")` falls back only if the key is missing, while NWS keeps the key and sets it to null. Change it to `props.get("event") or "Unknown"`, and apply the same pattern to the other alert fields, such as `props.get("areaDesc") or "Unknown"`.

**Separator.** `format_alert` already joins the lines of a single alert with `\n`. The tutorial separates whole alerts with `\n---\n`, so use `"\n---\n".join(...)` for the text content.